**I've gone through the plan and strategy tools on the Conquest MCP Server. What else is in the tool list, and is there anything for authoring plans or checking the service?**

Both are covered. The Conquest MCP Server, which connects Conquest's financial advice engine to Claude, has three plan-authoring tools, all sharing the `get_plan_authoring_` prefix: `get_plan_authoring_context`, `get_plan_authoring_current_data` and `get_plan_authoring_entity_instructions`. Two further tools have neither "plan" nor "strategy" in their names. One is `get_conquest_context` and the other is `get_service_health`. These five belong to the 21 tools that the Claude marketplace listing shows for the server.